listener-creator, a skill in Anthropic's Email Agent Demo, covers five kinds of user request. It applies when someone wants notifications about specific emails ("notify me when boss sends urgent emails"), automatic handling of certain emails ("auto-archive newsletters"), monitoring for patterns ("watch for package tracking emails"), scheduled actions ("daily email summary at 9am"), or custom email workflows. For each, the skill produces a listener, a TypeScript file that responds to email events.